**Q: I'm not a lawyer, but I've been asked to get our privilege log out. What happens when I reach that point in the privilege-log-review skill?**

If your role is set to Non-lawyer in Anthropic's claude-for-legal litigation-legal plugin, the skill warns you before service or designation: over-designation risks sanctions and loss of credibility, under-designation risks waiver, and a misdesignated production may be unrecallable. It asks whether you have reviewed this with an attorney. If not, it generates a one-page brief to bring to one, covering the matter, entry counts, flags and close calls, pattern observations, waiver-doctrine posture by privilege type, what could go wrong, and what to ask. It also points to your professional regulator's referral service, such as the state bar in the US.